**Put `www.example.com` in `blocked_domains` for my Claude Managed Agents search tool, and results from `example.com` aren't filtered out. Bug?**

That's the defined matching behavior. Managed Agents (beta header `managed-agents-2026-04-01`) treats a leading `www.` as a subdomain like any other, so `www.example.com` does not cover `example.com`. An entry matches its own host and that host's subdomains, not the domain above it.

List the bare domain to cover both forms. In Python:

```python
{"name": "web_search", "blocked_domains": ["example.com"]}
```

The bare entry also matches the site's other subdomains, such as `docs.example.com`. The same rule holds for `allowed_domains`, and for the `web_fetch` tool as well as `web_search`.